Imagine finding two credentials from the same partner in a `limited` cloud sandbox for Claude Managed Agents (beta): an API key, and a token sent to a `/v1/claude_code/routines/` URL. If the partner is on your list of trusted organizations, the API key survives the migration steps, to be removed afterward in a separate job along with relocating its calls. The second credential is treated as another organization's key even so, because it is a Claude Code routine token. Do not test it, since a valid request starts a run.